# Pairing session: why does the rule count stop at 20?

Two engineers are looking at a script that counts Workload Identity Federation (WIF) federation rules, the resources on Claude Platform that let an identity provider's JWTs act as a service account. The script makes one raw `GET` request to the Admin API's rule list endpoint.

**Mara:** It prints 20 every time, and I know we have more.

**Tomas:** You are reading a single page. The `limit` parameter defaults to 20 for rules, issuers and service accounts.

**Mara:** Then I'll ask for 500.

**Tomas:** The range is 1 to 100. Look at the body instead. It comes back as `{"data": [{"id": "fdrl_...", "name": "gha-deploy", ...}], "next_page": "..."}`. Take `next_page` and send it as the `page` query parameter on the next call.

**Mara:** Do I have to write that loop?

**Tomas:** Not with an SDK. In Python a plain `for` requests further pages as it needs them:

```python
client = anthropic.Anthropic()

count = 0
for rule in client.organization.federation.rules.list():
    count += 1
```

The `ant` CLI follows pages on demand too. Our TypeScript tooling would use `for await`, and the Go service `ListAutoPaging()`.

**Mara:** Now the total is higher, but last quarter's retired rules are missing.

**Tomas:** Those were archived, and lists leave archived resources out by default. Pass `include_archived=true` if the count should cover them.

**Mara:** I also fetch each rule's workspaces. Same cursor handling?

**Tomas:** None. `GET /v1/organizations/federation_rules/{rule_id}/workspaces` is unpaginated and returns the complete set in one response.